**Avoiding full price for a document sent many times**

Generating context for each chunk means the same document goes to Claude again and again, once per chunk. Handling one document's chunks back to back turns that repetition into savings: a slightly more expensive first call stores the document, and every later call for that document reuses the stored copy at a reduced token rate. The Claude API feature behind this is prompt caching, and the Claude Cookbook guide on contextual retrieval (September 13, 2024) relied on it to keep Contextual Embeddings affordable to build.